**Offboarding a Claude Enterprise owner by script**

*One of our owners is leaving on Friday. My offboarding job removes people with `DELETE /v1/organizations/users/{user_id}`. Will it handle her too, or could I demote her through the API first?*

Neither route works. Members who hold one of the administrative roles, `owner`, `membership_admin` or `primary_owner`, cannot be removed or modified through the Admin API. A role update aimed at such a member returns 400, so demoting her by API is ruled out as well. Those three roles are assigned in claude.ai organization settings, which is where her role has to be managed. Have the job read each member's `role` first and flag anyone with an administrative role for a person to handle.